A paralegal at an energy company learns from a colleague about an important agency notice that never appeared in the weekly digest. The agency oversees a business line the company entered recently. He prepares to report that the news feed is broken.

He should check the configuration first. In Reg Monitor, the regulatory-feed agent template in Anthropic's claude-for-legal repository, the `materiality-filter` worker reads a table headed `## Regulators we watch`. The README calls this watchlist "a coverage assertion you made": the deploying team chose which regulators are on it, and a regulator left off may still publish something material. Missing one is "a configuration bug, not a feed bug."

If the agency is absent, the fix is to add it to the `## Regulators we watch` table. Teams are expected to add or remove regulators whenever their footprint changes.